**`access_not_configured` on a Google page after clicking Open Claude Console. Can I fix this myself? Product is Claude Models on Google Cloud (Anthropic managed).**

The fix belongs to your Google Workspace or Cloud Identity administrator. That code, like `admin_policy_enforced`, appears on the "Access blocked" page that Google shows when it blocks a person from the Claude Console, which Google treats as a third-party app. Read the page, because it can carry a message from your administrator or offer a way to request access. To remove the block, the administrator allows the Claude Console app in the Google Admin console, starting from **Security > Access and data control > API controls**. The change can take up to 24 hours to take effect.